**Troubleshooting: `cited_text` in a Claude search result citation is longer than the claim**

**Symptom.** A Messages API request to `claude-opus-5-6` includes a `search_result` block, meaning your own content with a source and title, and citations are enabled. The answer discusses only authentication, yet the citation's `cited_text` also contains a sentence about rate limits.

**Cause.** The smallest unit that `claude-opus-5-6` can cite in a search result is a whole text block. It does not cite a substring inside a block. The `cited_text` field reproduces every cited block in full and concatenates them, matching `content[start_block_index:end_block_index]` joined. When authentication and rate limits share a block, citing either topic returns both.

**How to confirm.** Look at the indices. If the result has one text block, the citation shows `start_block_index: 0` and `end_block_index: 1`. The start is the 0-based position of the first cited block and the end is exclusive and always greater, so that range covers the entire content.

**Fix.** Divide the content into smaller blocks, one topic each:

```json
{
  "type": "search_result",
  "source": "https://docs.company.com/api-guide",
  "title": "API Documentation",
  "content": [
    {"type": "text", "text": "Authentication: All API requests require an API key."},
    {"type": "text", "text": "Rate Limits: The API allows 1000 requests per hour per key."}
  ],
  "citations": { "enabled": true }
}
```

A citation of the rate limit sentence alone now runs from 1 to 2, and its `cited_text` holds only that sentence.

**Effect on tokens.** Long quotations do not raise the output token count, since `cited_text` is excluded from it. The benefit of splitting is a more precise citation boundary.